**Apps pending review** is what an administrator clicks in the Google Admin console's API controls when someone has requested access to the Claude Console app for Claude Models on Google Cloud (Anthropic managed). The administrator points to the app there and clicks **Configure access**. An app that already appears under **Configured apps** is handled differently: point to it and click **Change access** instead of configuring a new app. Both routes continue with the same **Scope** and **Access to Google data** choices as a new app.